A speech therapy app's founder needs a contract with Anthropic before session notes can go to Claude. She doesn't know whether she can do it herself or must talk to someone, and her lawyer may want to change a few clauses.

The contract is the Business Associate Agreement (BAA), and HIPAA-ready Claude API access can be set up in two ways. Eligible organizations can enable HIPAA readiness directly in the Claude Console with Anthropic's standard BAA. Organizations that require a negotiated BAA work with their account team.

If the lawyer accepts the standard text, the Console path fits, provided that the organization is eligible and has no zero data retention (ZDR) arrangement, since self-serve isn't available with ZDR. Changed clauses mean the negotiated path. Neither path is open if Anthropic has a record that the organization doesn't process protected health information (PHI).